**Key order and the prefix check**

Key order in a request body has no effect on the prefix check, the Claude API's comparison of `system`, `tools`, and earlier messages against what a thinking block's `signature` recorded. The API parses the JSON first and compares the parsed result, so the text that was sent plays no part. Formatting is ignored for the same reason. On a model with preserved thinking, such as Claude Fable 5.1, these two messages are the same:

```json
{"role": "user", "content": "Hello"}
```

```json
{
  "content": "Hello",
  "role": "user"
}
```